"Was this set for our whole Slack team space, and if so, which one?" asks an operations lead at a publisher that has connected more than one Slack workspace to Claude. Her colleague checks with the `anthropic_beta_claude_tag_slack_workspace` data source in the Anthropic Terraform provider, which is public beta software.

The data source's `sources` block gives the settings level that each value comes from. Under `sources.environment_id`, `sources.guest_policy` and `sources.instructions`, the `slack_workspace` level holds a single read-only string, `slack_workspace_id`. It is the workspace's identifier and starts with `slws_`, the same prefix as the data source's `id`.

The name can mislead. In `find_one_by`, an argument also called `slack_workspace_id` takes Slack's own identifier, as in `slack.workspace_id`, which starts with `T`. The value at `sources.guest_policy.slack_workspace.slack_workspace_id` is the `slws_` form instead.